# Postmortem: thinking disappeared after a refusal fallback

**Setup.** A Python service made non-streaming beta calls to `claude-opus-5-5` with `BetaRefusalFallbackMiddleware`, the SDK's beta middleware that retries refusals on other models. One entry in its fallback list named Claude Opus 4.8 and set nothing else.

**Symptom.** Some answers had no thinking. Each of them began with a `fallback` block, which the middleware places at the start of a non-streaming message once per handover. Their `usage` described only the final request. (The PHP SDK would have shown the block only for retries that carried a credit token, along with `usage.iterations`.)

**Cause.** The requests omitted `thinking`. A retry takes the original request and applies one entry to it: a field with a value replaces the request's, a `null` field is removed, and a field the entry omits stays as the request had it, with `output_config` treated per subfield. Neither the request nor the entry said anything about thinking, so the fallback model's default applied. For Claude Opus 4.8, that means no thinking.

**Rejected fix.** One engineer added `thinking` to the first entry and expected later entries to inherit it. Entries don't accumulate, so the others would have been unaffected.

**Fix.** The team stated the setting on the request:

```json
{"thinking": {"type": "adaptive"}}
```

**Related finding.** A second code path sent `thinking: {"type": "between_tools"}`. This is the single setting that the middleware converts for the fallback model: the retry sends `disabled` in its place, unless the entry has its own `thinking` that applies.